A platform engineer at a game studio is automating a cap on how much the organization spends on Claude. Out of habit she types `.create(` in her editor, then `.update(`, and neither is offered. In the Anthropic TypeScript SDK, the beta `spendLimits` resource has no `create` or `update` method. The method for writing an organization spend limit is `set`.

The full call is `client.beta.organization.spendLimits.set({ ...params })`. It sends POST /v1/organizations/spend_limits and returns a `BetaSpendLimit` object. Unlike `retrieve` and `delete` on the same resource, `set` takes no spend limit ID as a positional argument, only the parameters object.

```typescript
// client: Anthropic TypeScript SDK client; params: the spend limit's parameters
const limit = await client.beta.organization.spendLimits.set({ ...params });
```

The other methods directly on `client.beta.organization.spendLimits` are `retrieve`, `list` and `delete`.